**`_state.json.train_ids` as the filter for analyzer traces**

`_state.json.train_ids` lists the train cases of an eval hill-climbing run on a Claude-powered app, and it decides which traces the analyzer subagent may see. Only files matching this pattern, with `<id>` in that list, are passed along, either as exact paths or as copies in a scratch directory:

```
vN/traces/<id>_rep<k>.json
```

The analyzer is also told to read nothing else under `traces/`. Handing over the whole directory is ruled out because the runner writes a trace for every case, held-out test cases included.